Mei is the only developer at a small logistics startup. Her tests showed that shipment problems are open-ended: the steps can't be written down ahead of time, so she has chosen an agent, a build in which Claude picks each next step and which tools to use. Now she is sketching a home-made setup to run the agent and its tools, and the work is crowding out everything else.

Managed agents cover that part. They provide a managed environment that runs the agent and its tools, so a developer who chooses an agent doesn't build that piece herself. Mei can drop her own setup and read Claude Academy's "What are managed agents?" page to get started. This option matters once an agent is the chosen build. For steps that can be listed in advance, a workflow still fits.